**Q: I keep seeing pdfjs-dist mentioned for showing PDFs on web pages. That's Mozilla's PDF.js, isn't it? And does the worker line in the examples matter?**

It is. pdfjs-dist is the package of PDF.js, Mozilla's JavaScript library for rendering PDFs in the browser, and it is under the Apache license. The worker line does matter: the PDF skill reference in Anthropic's anthropics/skills repository marks configuring the worker as important for performance. Its rendering example opens with the import and the worker setting, before loading any document:

```javascript
import * as pdfjsLib from 'pdfjs-dist';

// Configure worker (important for performance)
pdfjsLib.GlobalWorkerOptions.workerSrc = './pdf.worker.js';
```

`GlobalWorkerOptions.workerSrc` points to the worker script, here `./pdf.worker.js`.